**Manual retry on a second Claude model**

A manual retry is a way of handling a Claude refusal with nothing but your application's own logic. The code detects that the request was declined, sends it again with `model` set to a second model's ID on your platform, and leaves the conversation on that second model afterward. Without a fallback credit token, the retry may target any model. With a token, the target must be a permitted fallback model of the one first requested, for example `claude-opus-4-8` for Claude Opus 5. The second model validates the retry like any request, so check the model-dependent fields.